Tasks lasting 18.64s and 31.06s were built on tool calls of roughly a ten-thousandth of a second apiece, so executing the calculator accounted for a tiny share of the elapsed time. The shorter figure belongs to a compound interest problem that used 6 calls, the longer to a projectile problem that used 12. This comparison of per-call `durations` with task Duration comes from the sample Evaluation Report in the Claude Cookbook notebook "Tool evaluation", published September 10, 2025, with `claude-sonnet-4-6` set as the model in its Python code.